**Who checks the token subject for an authorization server?**

*Does the console verify that my auth server only accepts our agents, or is that on me?*

It's on you. In Claude Tag federated agent access, your authorization server performs the subject check itself, and the console has no connection check for token endpoints. The subject is the value in each token that identifies the agent. Your server must accept only the full subjects of your own organization's agents. At minimum, it must check that each token's subject starts with your organization's **Subject prefix**. Since the console runs no check against the endpoint, build this test into your server's validation.